**Four EFS buckets, four different labels. What does each mean?**

*The Claude Console shows Needs setup, Ready, Active and Failed last check across our buckets. Two are Amazon S3 and two are Google Cloud Storage, in case that matters.*

The provider doesn't change the meaning. For customer-owned storage in Enterprise Frontier Safeguards (EFS, in beta), these labels read the same on Amazon S3 and Google Cloud Storage:

- **Needs setup:** the **Test setup** step hasn't passed for the bucket.
- **Ready:** **Test setup** passed, but no workspace uses the bucket.
- **Active:** a workspace is set to use the bucket.
- **Failed last check:** the most recent check of the bucket didn't pass.

In your list, only **Active** tells you from the label alone that a workspace points at the bucket.